**The earlier Claude Desktop version returns after a restart on Windows**

Quitting Claude Desktop and opening it again on Windows can bring back the earlier version, even though IT installed a newer one while the app was open. This applies to third-party (3P) deployments that distribute versions with their own tools. One fix is to sign out of Windows and sign back in, which puts the person on the newer version. The other is in the sidebar of `.msix` installs when `disableAutoUpdates` is set: click **Relaunch to update**, then open the app again if it stays closed.